Lena manages a community arts center and has stared at an empty chat box in the Claude app for ten minutes, unsure how to ask for board-meeting visuals.

The example prompt in Claude Academy's "Visualize program data" use case gives her a pattern with four parts:

1. It describes the uploaded CSV, naming six programs and columns such as completion rates, satisfaction scores (1-5 scale) and cost per participant.
2. It names the deliverables: an Excel dashboard with multiple analysis sheets and a PowerPoint presentation of 8-10 slides.
3. It states what the board cares about most: program satisfaction, completion rates and demonstrable learning outcomes.
4. It gives design direction: consulting-firm quality, with colors that feel "professional but warm."

Lena can substitute her own classes, columns and board priorities, after enabling code execution and file creation in settings.